**The Claude button's CSS is untouched, yet its padding and text color are off on our site. Where do I look?**

Check your own style sheet. A broader rule there, such as one for `.nav a`, can override the button's styles, and the result no longer matches the specified colors and sizes. Fix your rule so that it skips elements with the `claude-button` class:

```css
/* before */
.nav a { /* your link styles */ }

/* after */
.nav a:not(.claude-button) { /* your link styles */ }
```

Afterward, a default light button should show `#141413` text with 8 pixels of padding above and below and 12 at the sides, at 14-pixel text on a 16-pixel root. This goes for sign-in and Linked billing buttons in Claude Platform OAuth, a prerelease Beta Service that can change and might not suit production use.